A price-comparison bot calls a retailer lookup tool that sometimes fails. When it does, the error goes straight back to Claude as a tool result and the loop continues. The developer would rather catch the failure first and either halt the run or deal with it in application code.

The bot uses the Claude SDK tool runner (beta), the helper that executes tool functions and feeds their results back to Claude, and the runner supports error interception. The helper `generate_tool_call_response()` / `generateToolResponse()` lets code inspect the tool result before it returns to Claude. While iterating over the runner, the developer calls it, checks whether the lookup failed, and then stops early or handles the error directly. This is a helper feature of the SDK rather than a parameter of the Messages API, and it avoids replacing the runner with a hand-written loop.